**Code review: moving a service to google-cloud-sdk 1.0.0 with tracing turned off**

*The pull request upgrades the google-cloud-sdk package of Anthropic's TypeScript SDK to version 1.0.0. It also adds an options object that is passed to the client:*

```ts
// Passed to the client
const clientOptions = {
  openTelemetry: false,
};
```

**Comment 1, on the version bump.** The title calls this a routine update, and I would reword it. Version 1.0.0 (2026-10-21) added support for the new API version 2026-10-21, and that addition was flagged as a breaking change. Please name the API version in the description and say which of our calls you tested on 1.0.0.

**Comment 2, on `openTelemetry: false`.** The option is spelled correctly and does what you intend. Passing it to the client disables the native OpenTelemetry tracing that the package gained in version 0.1.0 (2026-10-14).

**Comment 3, on what the option covers.** Your description only mentions trace volume, but the 0.1.0 tracing support also affected outgoing requests. They got trace context headers from the global propagator, the OpenTelemetry component that writes trace context into requests so that a trace can continue across services. Those headers are part of the tracing support that you are disabling here, so confirm that we are content to go without them.

**Comment 4, on scope.** The breaking change dates from 1.0.0 and the tracing option belongs to a feature from 0.1.0, so the two edits have separate reasons. I suggest two commits, so that we can restore tracing later without touching the upgrade.